**Q: To keep payloads small, I rebuild the assistant turn from just the text and tool calls before sending tool results. Is that fine with Claude Sonnet 5.6?**

Change that before you migrate. In a tool-use loop, where your code runs a tool and sends the conversation back to the Messages API, Claude Sonnet 5.6 needs every `thinking` block passed back unchanged. That rule includes the empty ones.

Empty blocks are normal on this model: by default, a Claude Sonnet 5.6 `thinking` block carries a signature and no text. A filter that keeps only text and tool calls, or that discards blocks because they look blank, removes exactly the blocks you have to return. Keep each `thinking` block as the API delivered it and include it in the next request without rewriting it.